PHP programs that reach the Claude API over raw HTTP or with a client other than the Anthropic SDK can still link API spans to their own OpenTelemetry traces. The request headers need to carry the trace context of the currently active span. To put it there, pass the headers to the `inject` method of the `TraceContextPropagator` instance.

```php
use OpenTelemetry\API\Trace\Propagation\TraceContextPropagator;

// $headers holds the headers of the outgoing Claude API request
TraceContextPropagator::getInstance()->inject($headers);
```